On Claude Opus 5, the overhead that the Claude API adds to enable tool use is either 286 or 406 tokens, provided that the request includes at least one tool. Four setting values map onto just these two figures: 286 goes with `auto` and `none`, and 406 goes with `any` and `tool`. Other models have their own figures, and wherever both are listed the `any`/`tool` one is higher. The setting that selects the figure is `tool_choice`.